**"Yes, and don't ask again" in a worktree session**

The "Yes, and don't ask again" choice for a Bash command makes Claude Code save a permission rule. In a session inside a worktree (a separate working directory of the repository), the rule goes to the main checkout's `.claude/settings.local.json`. It then applies in the main checkout and in every other worktree of that repository, and removing the worktree where you approved it doesn't delete it. There is an exception: on Windows, and in the other cases where Claude Code doesn't use the repository root, the rule stays with that one worktree.